`contact_center:read:list_recordings:admin` is the OAuth scope that the Zoom plugin's granular scopes reference attaches to all four Zoom Contact Center endpoints that list recordings. For List recordings and List engagement recordings it is the only scope shown. For List a user's recordings and List queue recordings it appears alongside a non-admin variant, `contact_center:read:list_recordings`, which has no `:admin` suffix. The Zoom plugin is a partner-built Claude plugin in Anthropic's knowledge-work-plugins repository.